**Q: I can `curl` my `/.well-known/mcp-registry-auth` file just fine, so why does `mcp-publisher login http` still fail?**

Your `curl` shows only that your own machine can download the file. HTTP authentication for the official MCP Registry (currently in preview) is a domain-based method, and the check happens elsewhere: when you run `mcp-publisher login http`, the Registry requests `/.well-known/mcp-registry-auth` from its own infrastructure. Login depends on whether the Registry can reach that endpoint, and a local success does not prove that it can. The request comes from cloud infrastructure instead of a browser on a residential network, so edge rules that block such traffic are the usual culprits. Repeat the test with the Registry's headers, ideally from a network other than your own.